# Decision Guide: Choosing a Spatial Analysis in the scvi-tools Skill

The Bio-Research plugin in `anthropics/knowledge-work-plugins` includes a scvi-tools skill whose spatial reference covers DestVI, which estimates cell type proportions per spot, and resolVI, which learns cell type assignments from spatial data. In the calls below, `sc` is scanpy, `sq` is squidpy, `sns` is seaborn and `model` is a trained resolVI model.

**You have an annotated single-cell reference and want proportions per spot.** Use the complete DestVI pipeline, `deconvolve_spatial(adata_spatial, adata_ref, cell_type_key="cell_type", n_latent=20, max_epochs_ref=200, max_epochs_spatial=500)`. Pass the annotated reference as `adata_ref` and the name of its label column in `adata_ref.obs` as `cell_type_key`.

**You want to see several DestVI proportions at once.** Create axes with `plt.subplots(2, 2, figsize=(12, 12))`, then call `sq.pl.spatial_scatter(adata_spatial, color=f'prop_{ct}', ax=ax, title=ct, show=False)` for each cell type `ct`.

**You want to compare proportions across tissue regions.** Cluster the spots and average the `prop_` columns, listed in `prop_cols`, within each cluster:

```python
sc.pp.neighbors(adata_spatial)
sc.tl.leiden(adata_spatial, resolution=0.5)
region_props = adata_spatial.obs.groupby('leiden')[prop_cols].mean()
sns.heatmap(region_props.T, annot=True, cmap='viridis')
```

**You want genes that differ between two resolVI cell types.** Run `model.differential_expression(adata, groupby="resolvi_celltype", group1="T_cell", group2="Tumor")`. The labels `T_cell` and `Tumor` are examples, and `resolvi_celltype` is the column of predicted labels.

**You have a new spatial sample and a trained resolVI model.** Use query mapping, which transfers the model to new data. The sample is read and given a counts layer, prepared and loaded against the trained model, fine-tuned for up to 20 epochs and labeled:

```python
query_adata = sc.read_visium("new_sample/")
query_adata.layers["counts"] = query_adata.X.copy()
model.prepare_query_anndata(query_adata, reference_model=model)
query_model = model.load_query_data(query_adata, reference_model=model)
query_model.train(max_epochs=20)
query_labels = query_model.predict(query_adata, num_samples=3, soft=False)
```